Files API uploads on Claude Platform are persistent. A file stays stored until someone deletes it or, if it was given an optional expiry, until that expiry arrives. A file uploaded without an expiry therefore remains until it is deleted. In the TypeScript SDK (0.119.0 or later), deletion takes the file's ID:

```typescript
await client.files.delete("file_011CNha8iCJcU1wXNR6q4V8w");
```